December 14 is the rollout start date that the claude.com changelog gives for a generally available feature on Claude's Team and Enterprise plans. The feature is a page where admins on those plans see their organization's next steps together in one place. Its name is Home, and the changelog's wording is "generally available on Team and Enterprise plans, rolling out from December 14."